# Troubleshooting a Claude Desktop migration to the Enterprise Admin Console

These entries cover problems that appear after a Claude Desktop fleet moves from MDM, a bootstrap server, or in-app configuration to the Enterprise Admin Console. "Automatic import" is the console option that copies users' earlier work on the device so that it appears under the organization.

**The app opens as standard Claude Desktop and ignores the console.**
Look for leftover managed settings. If an empty `bootstrapUrl` is all that remains, the app disregards the admin console. Remove the configuration profile or registry policy, including one with nothing but bootstrap keys, and delete the keys outright. On Windows, delete the registry values under both `HKLM\SOFTWARE\Policies\Claude` and `HKCU\SOFTWARE\Policies\Claude`.

**A pilot device shows no migrated work.**
Check whether it previously migrated into another admin console organization, such as one used for testing. That device won't migrate again. You can let its user import earlier sessions instead.

**Uploaded plugins, saved skills, or scheduled tasks are missing.**
The app skips each of these when the matching feature is turned off. Optional plugins are skipped too when the organization doesn't offer them yet. Changing those settings afterward doesn't bring the skipped items over. For devices still waiting to migrate, turn on the features you want and add your marketplaces on the **Plugins** page under **Organization settings > Desktop 3P**. Turn on Design and Slides if users have designs or slide decks.

**Some devices migrated fewer items than others.**
Compare app versions. Releases before Claude Desktop 5.11492.0 migrate fewer items, and updating later recovers few or none of them. Bring the remaining devices to 5.11492.0 or later before their users sign in.